`tool_result` is the block in which an application answers a Claude API memory tool request from a Claude 4 or later model. Claude asks for an operation in a `tool_use` block, the application runs it against storage it controls, and the outcome goes back with `tool_use_id` set to the request's `id`.

Request:

```json
{
  "type": "tool_use",
  "id": "toolu_01C4D5E6F7G8H9I0J1K2L3M4",
  "name": "memory",
  "input": {"command": "view", "path": "/memories"}
}
```

Answer:

```json
{
  "type": "tool_result",
  "tool_use_id": "toolu_01C4D5E6F7G8H9I0J1K2L3M4",
  "content": "Here're the files and directories up to 2 levels deep in /memories, excluding hidden items and node_modules:\n4.0K\t/memories\n1.5K\t/memories/customer_service_guidelines.xml\n2.0K\t/memories/refund_policies.xml"
}
```